The tres-ledger-link skill, which builds TRES Finance ledger URLs inside the TRES Finance plugin for Claude Code, sets two formatting rules for filters. Multi-select filters, those that accept several values, put all values under one key joined by commas and never repeat the key. Boolean filters never carry `=false`, since `false` is already their default.

```
?platforms=ethereum,bsc                 correct
?platforms=ethereum&platforms=bsc       never
```